**Q: Claude Desktop on 3P says "Claude can't sign you in to `<server-name>` through this plugin." Where should I look first?**

For this message about a plugin's remote MCP server in Claude Desktop on 3P (third-party), check the device and the server's entry:

- `disableDeepLinkRegistration` must not be `true`. Leave it unset or `false`.
- `claude://` links must open Claude Desktop on the user's device.
- The server's entry in the plugin's `.mcp.json` must be valid. Run `claude plugin validate <plugin-folder>` on the plugin's own folder, and test in Claude Desktop too, since the app's own Claude Code version can skip an entry that your terminal's version accepts.
- The entry must have no `oauth.clientId`.

The similar message that begins "Claude couldn't sign you in" points to the authorization server instead.